The **Connectors** card is where a Claude for Government administrator applies connectors to **Claude Code**, and each connector applied there adds a network destination. The standalone Claude Code command-line tool reaches the address of every such connector from the user's device. When a connector uses OAuth, the tool also reaches that connector's sign-in service from the device.